**I never pinned a geography on my lead agent, so I figure it's neutral and can roster a pinned worker. Correct?**

No, unset doesn't act as a wildcard. In Claude Managed Agents (beta), an agent pins its inference geography with `model.inference_geo`, and pins must be uniform across a team. The coordinator, meaning the agent that delegates, and every member of its roster must all carry the same value or all be unset. An unpinned coordinator can roster only unpinned agents, and a pinned one only agents pinned to the identical value. Saving an agent with a mixed roster fails with a 400 validation error.

You have two fixes: use an unpinned version of that worker, or pin the coordinator and all roster members to the worker's value.